# Defaults first, then per-tool settings: configuring a Claude Managed Agent in Java

Tool configuration for a Claude Managed Agent (beta, Anthropic Java SDK) works at two levels. The agent toolset, built with `BetaManagedAgentsAgentToolset20260401Params`, has one default configuration for the toolset and separate configurations for individual tools. The agent below, a GitHub assistant running on `claude-opus-5-6`, uses both levels.

```java
var agent = client.beta().agents().create(AgentCreateParams.builder()
    .name("GitHub Assistant")
    .model(BetaManagedAgentsModel.of("claude-opus-5-6"))
    .addMcpServer(BetaManagedAgentsUrlMcpServerParams.builder()
        .name("github")
        .url("https://api.githubcopilot.com/mcp/")
        .build())
    .addTool(BetaManagedAgentsAgentToolset20260401Params.builder()
        .defaultConfig(BetaManagedAgentsAgentToolsetDefaultConfigParams.builder()
            .permissionPolicy(BetaManagedAgentsAutoPolicy.builder().build())
            .build())
        .addConfig(BetaManagedAgentsWebFetchToolConfigParams.builder().enabled(false).build())
        .addConfig(BetaManagedAgentsWebSearchToolConfigParams.builder().enabled(false).build())
        .build())
    .addTool(BetaManagedAgentsMcpToolsetParams.builder()
        .mcpServerName("github")
        .build())
    .build());
```

**The default level.** `.defaultConfig(...)` receives a `BetaManagedAgentsAgentToolsetDefaultConfigParams`. Inside it, `.permissionPolicy(...)` is given an empty `BetaManagedAgentsAutoPolicy` builder, which makes the auto policy the toolset's default permission policy.

**The per-tool level.** `.addConfig(...)` is repeated, with one call per tool. The class passed in identifies the tool: `BetaManagedAgentsWebFetchToolConfigParams` for web fetch and `BetaManagedAgentsWebSearchToolConfigParams` for web search. Setting `enabled(false)` on each turns both off. Either one is switched to true only when the job as described needs the web.

**The second toolset.** Counting the outer builder calls gives one `addMcpServer` and two `addTool`. The first `addTool` carries the agent toolset just described. The second carries the MCP (Model Context Protocol) toolset, which is the partner of the `addMcpServer` declaration. The declaration names the server `"github"` and gives its URL, and `mcpServerName("github")` adds the toolset under that same name.

Because agents are persistent, this create call belongs in setup code, and later sessions refer to the stored `agent.id()`.